**What's the iteration cap called in each language for Claude's SDK tool runner, and do I need it when I manage history myself?**

It is optional, and it is how you bound the loop. In the beta tool runner the names are:

- Python: `max_iterations`, as in `max_iterations=10`
- TypeScript: `max_iterations`, as in `max_iterations: 10`
- C# and PHP: `maxIterations`
- Java: `.maxIterations()`
- Go: `MaxIterations`

The cap goes with a second precaution. When you take over message history by modifying the runner's messages in the loop body, make those changes conditional. A turn with no tool calls should leave the state untouched, so that the runner can still exit the loop on its own.